**`assume_role_policy` of the EFS transcripts and review roles**

The `assume_role_policy` (trust policy) of the transcripts and review roles in the Enterprise Frontier Safeguards (EFS) Amazon S3 Terraform file names Anthropic's AWS account as principal and allows `sts:AssumeRole` under these conditions:

```hcl
Condition = {
  StringEquals = {
    "aws:PrincipalOrgID" = local.anthropic_aws_organization_id
    "sts:ExternalId"     = local.external_id
    "sts:SourceIdentity" = each.value.source_identities
  }
  ArnLike = {
    "aws:PrincipalArn" = each.value.caller_pattern
  }
  ArnNotLike = {
    "aws:PrincipalArn" = local.pathed_roles
  }
}
```

A caller therefore needs Anthropic's AWS organization, the matching external ID, an allowed source identity and a matching ARN, and can't be a role under a path. `sts:SetSourceIdentity` drops only the external ID. This copy is for review; customers run the **Connect storage** dialog box's file.